Someone building a birdwatching log wants to print each of Claude's replies while species lookups run, but worries that touching the loop will break it. What happens before and after their code executes?

Each pass of the Claude SDK tool runner (beta), the helper that automates tool calling, has four steps:

1. It sends its current state to the Messages API.
2. It yields the response message to your loop.
3. Your loop body runs, and can read the message or modify the runner's state.
4. It checks whether you changed the message history.

Step four branches. With untouched history and tool calls in the message, the runner appends the assistant message plus the tool results and goes around again. With untouched history and no tool calls, the loop exits. With changed history, it skips the append and uses your state as is. Printing only reads the message, so the default path continues.